API error objects in Anthropic's SDK for the Claude API gained three pieces of information with the error codes release of November 4, 2026: the API's error code, its message, and its details. With those carried on each API error, application code could respond to one cause of a failure without parsing the response body. The feature had a prerequisite, which was updating to the latest version of the SDK.